`pi_remediation_plan_fetch` is one of three remediation plan tools in the Pi Security plugin for Claude. The other two carry `package` in their names, and one of those is the only remediation tool ending in `_prepare`. The Claude marketplace listing for Pi Security gives the three names as follows:

```
pi_remediation_plan_fetch
pi_package_remediation_plan_prepare
pi_package_remediation_plan_fetch
```